**Switching off an API key while keeping the option to restore it**

An admin of a Claude Console organization who wants to stop a key but might need it again should deactivate it and not archive it. A deactivated key comes back once its status is set to `"active"`, whereas an archived key stays archived. Requests using the key begin to fail as soon as it is inactive. The Admin API performs the deactivation through `client.beta.organization.api_keys.update()` in the Anthropic Python SDK, version 1.1.0 or later.

```python
key = client.beta.organization.api_keys.update(key.id, status="inactive")
print(key.name, key.status)
```